**Large codebase, dozens of Claude API call sites. Any shortcut for adding Fable 5 fallbacks?**

Two resources help here: Anthropic's migration guide and the `claude-api` skill. Both are meant to help you add fallbacks across a codebase quickly, so that requests blocked by Claude Fable 5's safety classifiers get retried on Opus 4.8.

The job is worth doing thoroughly, since each API call needs the fallback configuration and no account-wide or session-wide switch supplies it. Make sure the sweep covers the less obvious request builders as well, including retry buttons, message regeneration and tool-use continuations, because these often construct their own requests and can omit the fallback without any warning.